**Q: Setting up prompt caching for a Claude Message Batch. My system prompt has an instruction plus a big document. Do both parts need `cache_control`?**

Anthropic's Python example of a cached batch marks only the document. There, `system` is a list named `shared_system` that contains two text blocks. The short instruction comes first and has no `cache_control` field. The large document that all requests share comes second, and it carries `"cache_control": {"type": "ephemeral"}`, the marker for prompt caching:

```python
shared_system = [
    {"type": "text", "text": "You are a literary analyst."},
    {
        "type": "text",
        "text": large_document_text,
        "cache_control": {"type": "ephemeral"}
    }
]
```

Every request in the batch then passes `system=shared_system` inside its `MessageCreateParamsNonStreaming`.